**Intake checklist: before you schedule OAuth work for an MCP tunnel in Claude Enterprise**

Use these questions when a team asks for sign-in to an MCP server that Claude reaches through an MCP tunnel.

1. **Is the work needed?** Close the request if the OAuth authorization server (the identity provider) is public, publishes public endpoint URLs, and has no source-IP allowlist that blocks Anthropic. All three must be true. If only your network can reach that server, members can't sign in from Claude until Claude's calls to it also travel through the tunnel.
2. **Can members' browsers reach the sign-in page?** The browser calls the authorization endpoint, so it must be public or on a corporate network that the device is on. A tunnel hostname won't do, because it accepts connections only from Claude. Claude makes the remaining calls (metadata, token endpoint, any dynamic client registration endpoint), each to a public URL or a tunnel hostname.
3. **Is the tunnel ready?** It must be running, set up with Helm or Docker Compose, with a configuration you can edit and a route to the MCP server.
4. **Who adds the connector?** Name an Owner or Primary Owner.
5. **Do you have the authorization server's metadata?** It's usually at `/.well-known/oauth-authorization-server` or `/.well-known/openid-configuration`.
6. **Which OAuth client will sign-in use?** Claude's own client relies on a Client ID Metadata Document. When the server supports neither that nor dynamic client registration, register a client yourself, give it the callback URL `https://claude.ai/api/mcp/auth_callback`, and write down the client ID.
7. **Will the connector use Tunnel OAuth configuration?** That setting, which holds the OAuth URLs in the connector, is used with dynamic client registration or your own client. Tell the Owner that switching it on makes the form select **Your own OAuth client**.